A travel-planning service has a lead assistant that hands flight searches and hotel comparisons to helper assistants. The developer fixed the lead's model requests to the US but left the helpers alone, and wonders whether that mix is acceptable.

It isn't. In Claude Managed Agents (beta), the `multiagent` field lets an agent pass work to other agents. Within that configuration, `subagents` and `workflows` each carry a `predefined_agents` list. The rule covers the lead agent together with every agent in those lists: either all of them pin the same `inference_geo`, or none of them has a pin.

The pin is the `inference_geo` value, `"us"` or `"global"`, in an agent's `model` object. The developer can give each helper the same pin as the lead:

```json
{"id": "claude-opus-5-6", "inference_geo": "us"}
```

Clearing the lead's pin, so that no agent in the group has one, also satisfies the rule.